**Q: OK to put the user's email or token in the query string of my MCP elicitation URL? Makes lookup easy.**

No. In URL mode elicitation, where a Model Context Protocol server asks the client to send the user to a web address, the 2026-07-28 specification says the server MUST NOT include sensitive information about the end user in the URL that it sends to the client. The prohibition covers credentials and personally identifiable information, among other things.

To connect the visit to the right person, the third-party authorization pattern has the server store internal state binding the elicitation request to the user's identity. The server MUST also verify the identity of whoever opens the URL before it accepts information.